**Conditions attached to the update reminder's benefit on Claude Sonnet 5.5**

The update reminder is a harness message asking Claude Sonnet 5.5 to tell the user briefly what it is doing and then continue. Its documented effect has three parts: updates come more often, the longest silences get shorter, and task quality shows no measurable change. That result is stated for a particular setup, namely `high` effort (effort controls how much the model thinks) with a tool for messaging the user available to the model.